A Cowork session gets refused on a machine whose MDM policy or managed settings file permits only an LLM gateway with this setting (Claude Code v2.1.285 or later):

```json
{ "allowedProviders": ["customEndpoint"] }
```

The refusal applies when Desktop is signed in to claude.ai and the Cowork session runs directly on the user's machine, because such a session counts as `"anthropic"`. Adding `"anthropic"` to `allowedProviders` admits it, with a side effect: the list then also permits sessions that go straight to Anthropic rather than through the gateway.